**Message template: asking a customer for a relink window**

*When to send it.* This template suits an app on Linked billing, part of the Claude Platform OAuth beta, whose connection to a customer's Claude organization has a refresh token. Such a connection needs an unlink and a new approval when the token nears its 1-year expiry, when it's lost or leaked, when the code exchange's response is lost, or when you change the operator service account and use this customer's OAuth tokens. Address it to a person with the Admin or Billing role in the customer's organization.

> Hello,
>
> The refresh token for the link between your Claude organization and our app is close to its 1-year expiry, so we need to link you again. Could we pick a time when you're free to approve?
>
> At that time we'll unlink your organization. New requests billed to you typically stop within about 10 seconds, while requests already running will finish and be billed to you. Billing resumes once you approve and our system exchanges the approval's code.

*Notes for the sender.*

- Agree on the time before touching anything, since billing is down from the unlink until the new code exchange succeeds.
- Unlink only if the profile reads **Linked**.
- Request the same scope as before, `offline_access` included.
- Keep the customer's existing user profile. The unlink leaves it in place as **Unlinked**, and creating another would split usage history across two profiles.
- To cover the gap, send requests with `bill_to: "self"`, which puts the cost on your organization.
- Overwrite the stored `connection_id` and OAuth tokens with the new values. The profile shows **Linked** again.